Roles settings, at https://claude.ai/admin-settings/roles, serves two purposes for a claude.ai organization: setting up custom roles and assigning them to groups. The page is under **Organization settings**. Custom roles there have an **Admin permissions** tab, on which **Owner access** is a row. The tab may also show a **Security posture** row, whose **Can view** and **Can manage** settings give the role access to the Security posture page. That row is not present in every organization; those on a HIPAA-ready Enterprise plan do not have it.